Anthropic's article "Don't let infrastructure slow down your agent build" offers a partial explanation for why software engineering made up almost half of the agent tool calls that Anthropic analyzed on its public API. Anthropic thinks part of the reason is that software teams already have what an agent needs. The article names three things: code the agent can read, a place to run, and tests that show whether the work is right. It adds that most teams in an enterprise don't start with these.